The Claude for Government host is the hostname portion of `bootstrapUrl`, the Claude Desktop setting that points the app at Claude for Government. It is the same domain name the agency already uses to access Claude for Government, and it fills the placeholder in `https://<claude-for-government-host>/gateway-api/user/bootstrap`. An IT administrator who isn't certain of the domain can ask the agency's Anthropic representative.